**Walkthrough: Following One Request Through S&P Global - Adaptive Retrieval**

Consider an analyst working on a research question about the energy sector who has S&P Global - Adaptive Retrieval available. This Claude marketplace plugin comes from Kensho, which the plugin's listing identifies as the AI innovation engine of S&P Global. The request involves four activities.

1. **Asking.** The analyst writes the question as a natural language query, meaning plain wording of the kind one person would use with another.
2. **Routing.** The system directs the request dynamically across S&P Global data sources, which extend from Market Intelligence to Energy data.
3. **Querying.** Queries against those sources are generated by the system automatically.
4. **Assembling.** The results are put together automatically and carry citations.

Only the first activity belongs to the analyst, and the plugin performs the other three.

A research question like this one matches the work that the listing has in mind, since it describes Adaptive Retrieval as ideal for deep research and multi-step analysis. It gives the same description for autonomous agent workflows.

Suppose the analyst's team also needs structured data access for other parts of its work. In that case it does not have to give up the flexible tool, because S&P Global - Deterministic Retrieval can be used next to Adaptive Retrieval by teams that require both kinds of access.